Slack members needn't infer from silence or a changed answer that a guest has altered how Claude Tag behaves. In a channel where Claude had been replying, the first guest's arrival prompts a brief post on how it responds with guests around, and the last guest's departure prompts one confirming the usual setup has returned. Channels shared across workspaces or with another company get neither post. These notices belong to the **Restrict** and **Channel only** values of **How should Claude work in channels with guests**.